**How to go from no QuickBooks company to a first benchmark in Claude**

These steps follow the capabilities that the Intuit QuickBooks Plugin's listing on claude.com describes for someone who has not used QuickBooks before.

**Step 1: Create the company.** People new to QuickBooks can do this during the plugin's setup.

**Step 2: Connect the bank.** Once the bank is connected, the listing says, Intuit QuickBooks begins categorizing and analyzing transactions right away. Card accounts can be connected too. The plugin's bank feed tools include `bank_feed_list_connections`, `bank_feed_sync` and `bank_feed_transaction_import_start`.

**Step 3: Categorize and match.** Transactions can be handled as they arrive. Tool names in this area include `bank_feed_list_transactions`, `bank_feed_categorize`, `bank_feed_get_match_candidates`, `bank_feed_review` and `bank_feed_undo`.

**Step 4: Manage rules.** Four tools deal with bank feed rules: `bank_feed_create_rule`, `bank_feed_list_rules`, `bank_feed_update_rule` and `bank_feed_delete_rule`.

**Step 5: Reconcile.** Each account is reconciled to its statement.

**Step 6: Look at revenue.** Ask for sales broken down by customer or by product to see what is driving revenue.

**Step 7: Compare with peers.** The plugin can benchmark the business's results against similar businesses in its industry and region.